A first-time customer begins approving an app with an account that has no Claude Platform organization. They click **Set up Claude Platform**, create an organization in the Claude Console, come back to the approval and finish it. If billing isn't yet set up for that organization, the requests that the app bills to it fail. In Linked billing, the Claude API beta that charges an app's usage to the customer's organization, that failure is reported as `user_profile_not_billable`.